**One customer's files showing up in another's account**

A support engineer, Wei, gets an odd report: one customer's assistant can read a different customer's cloud drive. The logs show a clean OAuth exchange, and nothing was broken into.

Wei's product is a Model Context Protocol (MCP) server that links drives through URL mode elicitation, which sends the user to an external URL. The symptom fits the phishing attack in the 2026-07-28 MCP specification. An attacker triggers the elicitation and tricks a victim into completing the authorization. The benign server then receives the callback/redirect from the third-party authorization server and assumes it belongs to the attacker's request. The third-party tokens get bound to the attacker's session and identity instead of the victim's, resulting in an account takeover.

A successful callback does not show who authorized. The server MUST ensure that whoever completes the authorization flow is the user who started the elicitation request.